A pub-quiz company's question-writing agent is assembled afresh in code for every venue: a model name here, a prompt string there, a list of tools copied between files. The quizmaster who knows what makes a good round cannot read code, yet she has opinions about the prompt and wants to try them out.

In Claude Managed Agents, those settings belong in an agent configuration. It is a reusable, versioned definition of what a session runs, covering five things: the model, the system prompt, the tools, the MCP servers and the skills. One configuration can be reused for every venue's sessions in place of the copied fragments.

The quizmaster's wish is met by the Console agent builder, a visual interface in the Claude Console for creating, configuring and testing agents. She and the developer can adjust the quiz agent there and test the result.